**Governance in Oracle's AIDP plugin for Claude Code: what's covered?**

Four areas are named. The Oracle AI Data Platform Workbench Engineer Agent, made by Oracle and listed in the Claude plugin marketplace, governs the Oracle AI Data Platform (AIDP) through roles, the credential store, Delta Sharing and audit logs. The listing states it in one phrase: "Governs the platform (roles, credential store, Delta Sharing, audit logs)". Governance is one part of what this 37-skill agent does in Claude Code, alongside writing Spark SQL from plain English and operating the Spark/Delta lakehouse.